**An agent went off track mid-task. How do I end only its session?**

*We host our own Claude Managed Agents sandboxes. What do I call, and is the shutdown instant?*

Send `POST /v1/environments/{environment_id}/work/{work_id}/stop`, with the ID of the work item behind that session. The endpoint is in beta (header `managed-agents-2026-04-01`).

By default it is not instant. The request asks the worker handling the session to shut it down, and the work item first shows `stopping`. The worker notices at its next lease heartbeat, cancels the tool calls the session has in flight, and confirms. Only after that confirmation does the item read `stopped`. One exception applies: a Python SDK worker cannot cancel a synchronous custom tool defined with `@beta_tool`.